**SEP-2322 and the rejected two-model option**

SEP-2322 (Multi Round-Trip Requests), a Model Context Protocol (MCP) proposal created 2026-02-03, considered giving developers two separate programming models for elicitation, the mechanism by which a server asks a client for more information. Developers would have chosen by deployment type, single-process or multi-process, which would have kept `await` semantics available. The option was rejected because it would have added complexity to the developer experience and made switching between single-process and multi-process deployments more difficult.